**How do I turn Claude's response back into a message for the next request in a Ruby MCP client?**

The Ruby client in the Model Context Protocol (MCP) "Build an MCP client" tutorial (docs version 2026-07-28) uses a private helper, `assistant_content(response)`. It converts each content block from the Anthropic Ruby SDK back into request parameters, covering four classes under `Anthropic::Models`: text, tool use, thinking and redacted thinking.

```ruby
def assistant_content(response)
  response.content.filter_map do |block|
    case block
    when Anthropic::Models::TextBlock
      { type: "text", text: block.text }
    when Anthropic::Models::ToolUseBlock
      { type: "tool_use", id: block.id, name: block.name, input: block.input }
    when Anthropic::Models::ThinkingBlock
      { type: "thinking", thinking: block.thinking, signature: block.signature }
    when Anthropic::Models::RedactedThinkingBlock
      { type: "redacted_thinking", data: block.data }
    end
  end
end
```

Append the result with `messages << { role: "assistant", content: assistant_content(response) }`. Keep thinking blocks unchanged, signature included, or the API rejects the follow-up request.